# Glossary for customer-owned storage in Enterprise Frontier Safeguards

Enterprise Frontier Safeguards (EFS) is in beta. These entries explain terms that appear when a workspace uses an Amazon S3 bucket.

**Customer-owned storage.** The EFS feature that keeps a workspace's Sealed Safety Data in a bucket in your own cloud account.

**Anthropic-managed storage.** The place a workspace's Sealed Safety Data might go while its change to a first bucket is still taking effect.

**Active.** A status shown for a bucket in **Storage destinations** in the Claude Console. It can appear before a change takes effect, so it doesn't prove that objects are arriving.

**`slab/` and `safeguards-data/slab/`.** The bucket prefixes to watch after a change. New objects there show that a workspace has begun using the bucket, unless another workspace already sends data to it. For a shared bucket, ask your Anthropic account team before sending real traffic.

**Legacy Zero Data Retention (ZDR).** An arrangement that changes the waiting period on Claude Platform. For an existing Legacy ZDR workspace receiving its first bucket, Anthropic keeps no more of the workspace's data than Legacy ZDR does until the change takes effect.

**Old bucket.** The bucket a workspace leaves when it moves to another bucket or off EFS. Neither move is immediate, so keep the old bucket and Anthropic's access to it. When the move is between two Amazon S3 buckets in one save or request, new Sealed Safety Data can continue to reach the old bucket for a while, and the move alone sends no new data to Anthropic-managed storage.

**Policy for new workspaces.** A policy that can make customer-owned storage a requirement for every new workspace that keeps Sealed Safety Data.